Take one labeled Word document and two ways a member might alter the upload. Encrypted, it is still a file able to hold a Microsoft Purview label, but Anthropic may be unable to read one. Zipped, it becomes a kind of file that gets no label read, like an image or a text file. The beta file checks of Claude Enterprise Inference hooks report these outcomes to the organization's AI security server under separate `sensitivity_labels.type` values in the file frame: `unreadable` for a label Anthropic couldn't read, and `not_applicable` for a file type it doesn't read labels from.